**My gateway is written against the bare Messages endpoint. Will Claude's API give me parsed chunks?**

*I maintain an in-house HTTP gateway and figured that turning on streaming would hand me tidy text pieces to forward.*

It won't. Setting `"stream": true` on a Messages API request returns server-sent events (SSE), a sequence of named events that each carry JSON data. In a direct API integration, handling those events is your code's job: `message_start`, the content block events, `message_delta`, `message_stop`, and any `ping` events mixed in. Anthropic's recommendation for streaming mode is to use one of the client SDKs instead. The Python SDK, for example, exposes the reply text through `stream.text_stream` and can collect the whole `Message` with `stream.get_final_message()`. Keeping the gateway on plain HTTP is possible, provided you write that event handling yourself.